Would several cooperating agents catch more than one model session working alone? A platform engineer with a limited tooling budget needs the answer before choosing between them.

The authors of the pull request review crew in anthropics/claude-quickstarts, where separate Claude agents find, prove, score, patch and re-check bugs, measured this on 98 pull requests. On the 73 known bugs, the default setup, called Balanced, did about as well as a single plain Opus session: 52.7 fixed against 50.0. It also cost more, at $1.03 a pull request against $0.70.

The crew pulled ahead on real faults that weren't on the authors' list. Balanced fixed 117.3 of those and the plain Opus session fixed 88.0, as graded by Claude models. All of these figures are means over runs. In these tests, the engineer's extra spend would mostly show up as fixes for unlisted faults.